A screenwriting tool lets users load a whole season of scripts and ask for a rewritten episode. Its developer is searching for a setting to unlock the largest input size on Claude Fable 5.2 and another to turn reasoning off for quick edits.

The first setting isn't needed, and the second isn't available. Claude Fable 5.2 and Claude Mythos 5.2 share these specs:

- **Context window:** 1M tokens, which is both the default and the maximum.
- **Output:** 128k max output tokens.
- **Thinking:** adaptive thinking is always on, and the effort parameter controls its depth.
- **Tokenizer:** the one introduced with Claude Opus 4.7.

The full window is already in effect, and for quick edits the developer adjusts the effort parameter. Estimates of how many scripts fit should be based on that tokenizer, and each rewritten episode has to fit within the 128k output limit.